**The error handler is what crashes**

A car-wash chain's membership chatbot dies with a Python `KeyError` inside its own failure-handling code. The line reads the error code from a 400 response, assuming that one is always there.

The bot runs on message threads, the Claude API beta (header `message-threads-2026-08-12`) in which a continue request sends only new messages plus `previous_message_id`. Not every 400 on a request with `thread` carries `error.details.error_code`. Here a refactor had put `tools` back into continue requests, which yields a 400 without a code. Including `system` on a continue request does the same, as does omitting `previous_message_id`. These are examples, and other requests can behave this way too. Read the field defensively from the parsed JSON body:

```python
code = body["error"].get("details", {}).get("error_code")
if code is None:
    print(body["error"]["message"])
```

Then remove `system` and `tools` from continue requests, because the thread keeps the values from the create request.